**When I DM Claude in Slack one-to-one, whose account does the work run on? Mine or the company's?**

If you have connected a Claude account, a one-to-one direct message (DM) to Claude Tag runs on your own account. Claude Tag is Claude working in your team's Slack, and a DM has no channel to scope it to. It therefore uses your personal connectors, bills to your seat, and attributes the work to you.

Pull requests are the exception. The Claude GitHub App authors any pull request opened from that DM, just as it does for work in channels. From a DM, though, the app can reach only the repositories connected on your own account.